The **Allow direct messages** toggle for Claude Tag, which governs one-to-one and group DMs with Claude in Slack, is changed at `claude.ai/admin-settings/claude-tag`. An Owner of the Claude organization selects **Edit** on the **Direct messages** row and turns the toggle on or off in the dialog. Flipping it saves the change at once. While the **Enable Claude Tag in Slack** switch on that page is off, **Edit** can't be used.